# What changing `injection_location` can and cannot repair in a live session

A Claude Managed Agents session is running, and its calls to an outside API are failing. The key is an `environment_variable` vault credential: the sandbox holds a placeholder, and the secret is substituted at egress (this type is not supported with self-hosted sandboxes). Editing the credential's `injection_location`, which enables substitution in the request `header`, the `body` or both, helps in only some cases.

**It can repair a disabled location.** Suppose the service reads its key from a JSON field while `body` is off. An update with this payload turns it on:

```json
{"injection_location": {"body": true}}
```

Updates merge one field at a time, so `header` retains its earlier value. The reverse holds too: `{"body": false}` stops body substitution and leaves `header` as it was. The running session picks up the new setting on its next operation. To confirm the outcome, read `injection_location` in the API response, which always lists both `header` and `body` with their resolved values even when you sent only one.

**It cannot repair a networking gap.** The domain has to be covered in two places. The credential's `networking.allowed_hosts` governs which requests use the secret and does not govern which requests are allowed. Reaching the domain depends on the environment, whose networking must be `unrestricted` or list the host in its own `allowed_hosts`. A domain missing from either layer makes the secret-substituted request fail, whatever the location flags say.

**It cannot repair request signing.** A client that derives a signature from the secret, as AWS SigV4 does, computes it in the sandbox from the placeholder. The real value only appears later, at egress, so the service rejects the request under any combination of `header` and `body`.